# Design note: how a conversation finds its session

Claude Managed Agents keep sessions on the server, so an app built on them needs a way to tie a conversation to the right session. Four quickstarts in Anthropic's claude-quickstarts repository answer this differently.

**Share the ID.** The `chat-sdk/` quickstart treats each conversation as one persistent session, and the conversation ID is the session ID. Its research analyst runs in a browser chat on Vercel's Chat SDK, uses web search, and streams the brief through `event_deltas` previews beside a live feed of tool calls. An adapter swap takes the handler to Slack, Teams, Discord, Telegram, or WhatsApp.

**List and replay.** For the `assistant-ui/` spreadsheet analyst, sessions are both the thread list and the only state. The sidebar comes from `sessions.list`, and one pure reducer replays an old chat's event log. Attachments go to the Files API and mount into the sandbox before the message is sent. Neither this app nor `chat-sdk/` needs third-party credentials.

**Write the address into metadata.** The `linear/` quickstart is a stateless Bun webhook bridge that answers `@mentions` and assignments with a comment. On an `AgentSessionEvent`, it stores the Linear session and organization IDs in session `metadata` and posts a "thought" within Linear's 10-second window. The `session.status_idled` webhook later reads the metadata to post the reply. Installation uses Linear OAuth with `actor=app`, and the first workspace to install owns the bridge.

**Let another Claude client drive.** The `mcp-server-typescript/` quickstart wraps the Sessions API as nine MCP tools, so Claude Desktop, Claude Code, or claude.ai can list workspace agents, start sessions and relay messages. Eight tools map 1:1 to endpoints, and `wait_for_idle` turns the event stream into one request/response call.